`api:"required"` is the struct tag on required primitive fields in Anthropic Go SDK request structs, such as an `int64` or a `string`, and on required `time.Time` fields. These fields don't carry `omitzero`, the tag that drops zero values, so the SDK sends their zero value to the Claude API. In the illustrative `Point` type below, `X` is required and appears in the JSON as `0`.

```go
point := anthropic.Point{
	X: 0, // required field will serialize as 0
}
```